**No more switching to email for login codes**

Claims handlers at an insurance broker keep leaving their tasks to copy emailed login codes, and they ask Ingrid, the IT administrator, for something quicker.

Claude Desktop on third-party (3P), version 20.10192.0 or later, can let Claude look for a one-time sign-in code in the user's connected apps, such as email. Claude offers the code on the secure sign-in form, through which the app enters passwords and codes on a site. Ingrid updates the devices first, because earlier versions don't recognize the key, and then sets:

```json
{
  "builtinBrowserEnabled": true,
  "builtinBrowserSignInCodesEnabled": true
}
```

A code that Claude finds is part of the conversation. It goes to the broker's inference provider and stays in the conversation's history on the device. Organizations that use the Enterprise Admin Console don't set this key and use the **One-time sign-in codes** switch instead.